**How to show tool changes behind a cache miss in a Bash status line for Claude Code**

This procedure adds a note to Claude Code's status line, the script-driven bar at the bottom of the interface, when a change in tools is the likely reason for the latest prompt cache miss. It depends on `prompt_cache.last_miss_cause`, the object in the status line JSON where Claude Code reports the likely cause of the most recent miss. You need Claude Code v2.1.260 or later, and `jq` to parse the JSON.

1. Save the following as `~/.claude/statusline.sh`. The line `input=$(cat)` captures all of stdin, and each `jq` call pulls out one field.

```bash
#!/bin/bash
input=$(cat)
MODEL=$(echo "$input" | jq -r '.model.display_name')
ADDED=$(echo "$input" | jq -r '.prompt_cache.last_miss_cause.tools_added // 0')
REMOVED=$(echo "$input" | jq -r '.prompt_cache.last_miss_cause.tools_removed // 0')

if [ "$ADDED" -gt 0 ] || [ "$REMOVED" -gt 0 ]; then
    echo "[$MODEL] last miss: tools +$ADDED -$REMOVED"
else
    echo "[$MODEL]"
fi
```

2. Make it executable with `chmod +x ~/.claude/statusline.sh`.

3. Add the path to your settings, for example in `~/.claude/settings.json`:

```json
{
  "statusLine": {
    "type": "command",
    "command": "~/.claude/statusline.sh"
  }
}
```

The counts `tools_added` and `tools_removed` accompany the cause `tools_changed`, and they state how many tools entered or left the request. The `// 0` fallbacks are there because the counts aren't always available. The whole `last_miss_cause` object is `null` before the session's first miss, and it returns to `null` when Claude Code can't identify why the most recent miss happened. In either case this script prints the model name alone.